The clinical-trial-protocol-skill in Anthropic's life-sciences repository keeps all of its analysis data in a `waypoints/` directory, as JSON or markdown files called waypoints. Among them, `intervention_metadata.json` holds the intervention info, status and initial context. `01_clinical_research_summary.json` holds similar trials, FDA guidance and recommendations. `02_protocol_metadata.json` holds protocol metadata, and `02_sample_size_calculation.json` holds the statistical sample size calculation.

```
waypoints/
├── intervention_metadata.json
├── 01_clinical_research_summary.json
├── 02_protocol_metadata.json
└── 02_sample_size_calculation.json
```

The directory also contains markdown files with the protocol text.